An online furniture retailer connects Claude to its inventory servers from Kubernetes. The team has copied the connector images into a company image store that requires credentials, and an engineer wonders whether she must look up and paste an image hash for each one.

With a Helm deployment of the Claude Enterprise MCP tunnel stack, she makes two changes to use a private registry. Her pull Secret goes in the list under `imagePullSecrets`. Then, under both `gateway.image` and `tunnel.client.image`, she sets `repository` and nothing else, which lets the digests that come with the chart apply to her copies. Those copies need to be made by digest, with a tool such as `crane copy` that keeps it.

One case differs. If she built her own images for a forward proxy, she sets `digest` in addition to `repository` for those images.